**Reading the whole message before opening a ticket**

Kenji staffs an internal help desk. A designer sends him a cropped screenshot from Claude Desktop, connected to a remote machine, that reads: "Image and document previews, file attachments, the Changes pane, and your computer's plugins are off."

Claude Desktop shows a notice like this in an SSH remote session, where Claude Code runs on a remote host, when the features that depend on SFTP aren't available. The crop removed the useful part: the notice's second sentence points to the fix. It contains a phrase such as "turn on SFTP", "see why SFTP doesn't start", "let SFTP reach your home folder", or "refused the second sign-in". Kenji asks for the full text and matches that phrase. Once the cause is fixed, the designer must quit and reopen Claude Desktop and start a new session.